The `thinking.display` setting started out as `"omitted"` by default on Claude Fable 5 and Claude Mythos 5, the two models launched on June 9, 2026. Claude Opus 4.8, Claude Opus 4.7, and Claude Mythos Preview had that same default. A Claude API caller who wanted readable summaries of the model's thinking had to ask for them by changing the value:

```
display: "summarized"
```